Everything that separates v5 from the baseline of a hillclimb eval is recomputed from snapshots, while the single step from v4 to v5 is taken from `change.patch`. Both views are lists of `{ rel_path, unified_diff }` pairs, each member a string. In the hillclimb/v2 `state.json`, the version's `Variant` object holds them under `diffs`, as `cumulative` for the baseline comparison and `incremental` for the step. The explanation shown above them in the report is markdown from `change_rationale`.